A second alert for a Safety Case file you've already seen doesn't have to mean a new investigation request. In Enterprise Frontier Safeguards (beta), Anthropic overwrites the file where it sits, for example when the case closes, and an Amazon EventBridge rule can match that write as well. The update depends on a valid file being there; without one, no closed file is written. Leave the file unmoved and unedited, and keep it as long as `status.type` says `open`. To learn the case's current state, read `status`.